The solo founder of a language-tutoring app has signed up for a monitoring service and has its credentials ready. He wants his Claude requests traced there and would like to set it up by clicking through a form.

The Claude Console has that form for adding an OpenTelemetry destination, which tells the Claude API where to send spans (records of model requests and tool uses) and how to authenticate. He needs the admin role in his organization.

1. Open the organization's OpenTelemetry settings page at https://platform.claude.com/settings/opentelemetry.
2. Click **Add destination**.
3. Fill in the fields, including **Provider**, **Span content** and **Workspaces**. **Name** is optional; a label such as "Acme's observability platform" works.
4. Click **Add destination** again to save.

After saving, the destination's own page opens, where **Send test** checks delivery.